**What to install and import before sending images and tools to Claude in Python**

Extracting data from an image with a Claude API tool takes a few pieces: a way to encode the file, a client to send the request, a chosen model and, in the Claude Cookbook's version, a way to display the picture. Encoding comes from `base64`, display from `IPython.display.Image`, and the client from the `anthropic` package. The command `%pip install anthropic IPython` installs both packages.

```python
import base64
from anthropic import Anthropic
from IPython.display import Image

client = Anthropic()
MODEL_NAME = "claude-opus-5-5"
```

These lines, which select `claude-opus-5-5`, open the recipe "Using vision with tools".